A game developer named Theo connects over SSH to a Windows build machine and runs Claude Code there. The saved `tui` setting names fullscreen, but these remote sessions open in the classic display. A coworker who uses iTerm2's `tmux -CC` integration mode reports the same thing.

Claude Code starts in the classic renderer in both situations: in iTerm2's `tmux -CC` integration mode, and when connected over SSH to Claude Code running on Windows. Claude Code picks its starting renderer from the first matching rule, and this rule sits above a saved `tui` setting.

It sits below the environment variable, though. To start in fullscreen rendering, a research preview, in either setup, Theo or his coworker sets `CLAUDE_CODE_NO_FLICKER=1` in the environment before starting Claude Code.